**Switching off verbose capture after debugging**

Hana's observability team at a fintech startup enabled extra diagnostics in Claude Code while chasing a bug. The bug is fixed, and she wants to turn the diagnostics off for everyone without sending developers another prompt.

Server-managed settings, the central configuration for Claude for Teams and Enterprise organizations, handle this quietly with a falsy value such as `0` or `false`:

```json
{
  "env": {
    "ENABLE_BETA_TRACING_DETAILED": "0",
    "OTEL_LOG_RAW_API_BODIES": "false"
  }
}
```

Claude Code applies these without the security approval dialog because they only switch detailed tracing and raw API body capture off. Any other non-empty value for either variable requires approval. If Hana later sets one to `1`, users in sessions where Claude Code asks for approval, such as API key sessions, will have to accept it.